For a TypeScript or JavaScript project that reaches Claude through Google Cloud, the first question is who manages the offering, since the Google managed and Anthropic managed versions use different clients. When the answer is Claude Models on Google Cloud (Google managed), install the Vertex package of the Anthropic TypeScript SDK:

```bash
npm install @anthropic-ai/vertex-sdk
```

After that install, the client to use is `AnthropicVertex`.